A connector, website, or app could accept a visitor's Claude account for sign-up or sign-in beginning December 16, 2026. Getting started did not involve requesting access, since developers created the app directly in the Claude Console. Testing was capped at 10 test users, and publishing the app for review came after that. The capability, launched in beta, was called signing in with Claude.